**Is it harmless to leave an old group setting on a plugin?**

*Cleanup feels optional. Surely once the organization says `required`, a group's leftover `available` no longer matters?*

It still matters. In the Claude Enterprise Plugins API, an installation setting on a group takes the place of the organization-wide value for that group's members. The two are not combined. With the organization on `required` and a former pilot group still on `available`, the pilot members remain on `available`.

To bring them in line, remove the group's setting, using the group's ID as `{target}`:

```
DELETE /v1/organizations/plugins/{plugin_id}/installation_settings/{target}
```

After that the group follows the organization's value. An Enterprise Admin API key with `write:plugins` can make the request.